**Q: What single number should my Claude model bake-off report?**

Cost per completed task, measured on your own traffic. A per-token price leaves out two things: failed attempts are billed like successful ones, and models differ in how much work they do to finish.

When you draw up the candidate list, add a stronger model running at lower effort (the setting that trades intelligence for cost within one model). A more capable model can finish a task with less work, which can cancel much of its higher token price. On Anthropic's SWE-bench Pro subset, for example, Claude Opus 5.5 at `low` effort came to $0.12 USD per solved task against $0.11 USD for Claude Sonnet 5.5 at its default `high`, although each Opus 5.5 token price is twice Sonnet 5.5's.